A translator named Ilse has a sore wrist and wants to speak her messages to Claude for a few weeks. She moves between a laptop at home and a phone on the train, and she is unsure which buttons to press on each.

The feature she needs is dictation, which turns speech into text in Claude's message box. On a computer, she presses the mic, speaks, and sends the message when she is ready. On her phone, she taps the mic, speaks, and then taps the arrow to send.

There is one more way to do it. Where the Claude app offers hold to talk, Ilse can keep the mic held down while she talks and let go to send. That gesture works only where the app provides it; otherwise the press-or-tap steps above are the way to dictate.